The maker of an appliance-manual assistant sends long manuals to the Claude API, so input tokens make up most of each test run's cost. His testing budget is small, and he plans to save by comparing new settings against last week's timings.

A measured latency search, which weighs speed changes on an eval, saves elsewhere. He begins with whatever makes later runs cheaper, and where input tokens dominate the cost of a run, as here, that means caching. If the plan is still too large, he shrinks the slice of tasks that each pass covers.

The side-by-side baseline stays. It is his current setup, run over the same tasks and interleaved with the candidates in every pass. It is never dropped, however small the budget.